A courier-dispatch service loses its connection, comes back, and works through every pickup request that its agent had left pending. Some had already been settled while it was offline, and a driver gets sent out needlessly. The service runs on Claude Managed Agents (beta), where `stop_reason.event_ids` on the latest `session.status_idle` event lists the tool calls to answer after reconnecting to a paused session. Some calls should be skipped even so.

Two conditions mark a call to leave alone. The first is that the session thread the call belongs to has terminated. The second is that the thread already shows an `agent.tool_result` or a `user.custom_tool_result` event for that call which the service did not send. The recovery code should test both conditions for each listed call before running the dispatch tool in its own system, and answer the calls that remain.